**Q: Want prompts in the collector, not Claude's replies. How?**

In Claude Desktop on 3P (third-party deployments), the `userPrompts` category of `otlpContentCapture` (content sent unredacted to your collector) includes Claude's responses, so this takes extra steps.

1. Update all devices first, because an older version still sends responses.
2. Leave `rawApiBodies` (request and response bodies) out of `otlpContentCapture`.
3. Set `OTEL_LOG_ASSISTANT_RESPONSES` to `0` in the `env` block of the highest-priority Claude Code managed settings. Do not use a per-user Windows registry policy for this.
4. Set `parentSettingsBehavior` to `"merge"` in those same settings. Without it, Claude Code can drop Claude Desktop's restrictions.

What users type in a rating is always sent.